One total per model does not reveal which API key or workspace used the tokens, or which service tier or context window the Claude API traffic fell under. Those views come from grouping the usage report on another dimension, with the limit that key, workspace and tier splits are unavailable to Claude Enterprise organizations. In the Usage and Cost Analytics API, the dimension goes in `group_by[]` on `GET /v1/organizations/analytics/usage`:

```
group_by[]=api_key_id
group_by[]=workspace_id
group_by[]=service_tier
group_by[]=context_window
```